**What remains to sign after confirmation on a cloud provider**

Nothing further needs signing with Anthropic for internal use or for non-promptable offerings, once the Anthropic account team has said that an organization may run Claude Opus 5.6 with zero data retention through its cloud provider. Promptable offerings are treated differently, and confirmation alone does not clear them. They have a prior step that is waived only if already-signed terms cover Claude Opus 5.6: accepting the Platform Zero Data Retention terms.